**I exported a new `ANTHROPIC_API_KEY`, but my Java app still uses an old key that our launch script passes as `anthropic.apiKey`. Shouldn't the environment variable win?**

It works the other way around. In the Anthropic Java SDK, a system property takes precedence over its matching environment variable. With both `anthropic.apiKey` and `ANTHROPIC_API_KEY` present, `AnthropicOkHttpClient.fromEnv()` prefers the property, which explains the old key.

The rule applies pair by pair: `anthropic.authToken` overrides `ANTHROPIC_AUTH_TOKEN`, and `anthropic.baseUrl` overrides `ANTHROPIC_BASE_URL`. To let your exported key take effect over the property, remove the `anthropic.apiKey` property from the launch script.